**Domain claiming with several domains**

Domain claiming in Claude Enterprise, which migrates personal Claude accounts on verified company domains into the Enterprise workspace, is simplest when an organization verifies all of its domains before initiating a claim. One claim and one deadline then cover every account. If the domains are onboarded in phases instead, every phase requires a claim of its own, and a claim has to finish its 30-day window before the next one can start. Verifying everything up front is recommended whenever it is possible.